**Swapped keys and the memory error changed wording. Progress?** My code updates a memory through the Claude API from a `limited` cloud sandbox in Claude Managed Agents (beta). It was a 403 before, and it's a different 403 now.

**Answer:** You have probably seen both restrictions on memory store, memory and memory version requests. When another organization owns the key, the message starts:

```
This credential's organization is not allowed from this sandbox or network.
```

Otherwise, a request that makes a change gets one starting:

```
Requests sent from a sandbox with restricted network access are not allowed to create, change or delete memory stores or memories.
```

Fixing key ownership removes the first cause, but an update is still a change, so it hits the second. Move the call out of the sandbox; `allowed_hosts` entries fix neither error.